**Quick one: smallest sensible `agents.create` call for a coding agent with no web tools? Claude Managed Agents, TypeScript SDK.**

Give it a name, a model and the agent toolset, then disable the two web tools by name:

```typescript
const agent = await client.beta.agents.create({
  name: "Coding Assistant",
  model: "claude-opus-5-6",
  tools: [
    {
      type: "agent_toolset_20260401",
      default_config: { enabled: true, permission_policy: { type: "auto" } },
      configs: [
        { name: "web_fetch", enabled: false },
        { name: "web_search", enabled: false },
      ],
    },
  ],
});
```

`default_config` enables the toolset with the `auto` permission policy, and `configs` turns off `web_fetch` and `web_search`. Under `auto`, a tool call can pause for approval, which your event loop has to answer: use `deny` when nobody is watching, and never `allow` every paused call. Store `agent.id` for later sessions.